`base_url` and `console_url` are the two URL settings among the six keys that `ant profile set` can write on a profile (a named sign-in) of the Claude Platform `ant` CLI.

```bash
ant profile set base_url <value> --profile other-ws
ant profile set console_url <value> --profile other-ws
```

In the latest version of `ant`, unless a key or token is piped to the command, an API request run with `--profile` and without `--base-url` goes to the profile's `base_url`, or to `https://api.anthropic.com` if the profile has none.